Three hand-kept allowlists sit in the config of a crossword-clue generator, one per deployment, each naming the models that accept its quick-versus-thorough toggle. The deployments are Claude Models on Google Cloud (Anthropic managed), Claude Models on Google Cloud (Google managed) and Microsoft Foundry (hosted on Anthropic).

The toggle maps to the effort parameter, `output_config.effort` on a Messages API request, which sets how many tokens Claude spends. The three allowlists can collapse into one, because these platforms share the same 18-model Messages API list:

- Claude Fable 5.2, 5.1 and 5
- Claude Mythos 5.2, 5.1 and 5
- Claude Opus 5.6, 5.5, 5, 4.8, 4.7, 4.6 and 4.5
- Claude Sonnet 5.6, 5.5, 5 and 4.6
- Claude Haiku 5.5

Microsoft Foundry (hosted on Azure) has a shorter list and would need its own entry. Claude Opus 4.5 is deprecated on Anthropic-operated platforms.